**System prompt text that sends Claude Sonnet 5.5 to its search tool**

The paragraph below offsets Claude Sonnet 5.5's occasional habit of answering chat and knowledge-work questions from training knowledge. Add it to the system prompt if your product supplies a search tool, after removing any language that discourages tool use.

```text
Use the search tool to check specifics that may have changed since your training, such as what is allowed, required, or charged, even when you feel confident. For researched work such as a report or a comparison, gather current sources rather than writing from your training knowledge.
```

Research and support products benefit most, since their answers rely on current details.